Tobias teaches a coding bootcamp and gives students a Claude Code plugin that checks their work whenever they commit. He is writing a commit command and asks himself how it should set off that check and whether to tell students about it.

The check is a plugin hook. According to the command-development reference in Anthropic's plugin-dev plugin, hooks execute automatically on events, commands can prepare state for hooks, and the hook interaction should be documented in the command. Its example stages `$1`, commits with message `$2` (the first and second arguments), and notes that the commit triggers the hook:

```markdown
---
description: Commit with pre-commit validation
allowed-tools: Bash(git:*)
---

Stage changes: !\`git add $1\`

Commit changes: !\`git commit -m "$2"\`

Note: This commit will trigger the plugin's pre-commit hook for validation.
Review hook output for any issues.
```